When one process generates a time-limited token for Claude Platform on AWS, called a short-term API key, the IAM permissions belong on the principal whose AWS credentials produced the token. Grant it everything a principal using SigV4 request signing would need, which includes `sts:GetWebIdentityToken`, `sts:TagGetWebIdentityToken` and `aws-external-anthropic:CreateInference`. Because the token counts as an API key, add the action that allows API key authentication: `aws-external-anthropic:CallWithBearerToken`.